**We're moving to EFS ZDR. Can every workspace keep running Managed Agents sessions like before?**

Don't count on it. When an organization is under EFS ZDR, the Enterprise Frontier Safeguards zero data retention arrangement (currently in beta), Anthropic's Claude Managed Agents service runs sessions only in some workspaces. The same limit applies when Anthropic Human Review is turned off.

Before the move, find out whether the workspaces that use `/v1/sessions` are among those where sessions run. Being able to run a session also doesn't bring it under the arrangement: Managed Agents is not eligible for EFS ZDR, sessions are stateful, and their transcripts persist until you delete them.